`download` on `client.files` starts the chain that puts a Claude Files API file on disk in TypeScript. Its response is read with `arrayBuffer()`, wrapped by `Buffer.from`, and written out by `fs.promises.writeFile`:

```typescript
import Anthropic from "@anthropic-ai/sdk";
import fs from "fs";

const client = new Anthropic();

const response = await client.files.download("file_011CNha8iCJcU1wXNR6q4V8w");
const content = Buffer.from(await response.arrayBuffer());
await fs.promises.writeFile("output.txt", content);
```

The result is a local file named `output.txt`. SDK 0.119.0 or later is required, no beta header is sent, and the Files API isn't offered on Amazon Bedrock or Google Vertex AI.